**A chime for only the alerts that matter**

Nadia, a technical writer, leaves Claude Code working on her documentation site while she edits in another window. She wired a sound to every alert, and now it plays too often. She wants it for permission and idle prompts only.

Her sound script is a Claude Code hook on the `Notification` event, whose `matcher` filters on notification type:

```json
{
  "hooks": {
    "Notification": [
      {
        "matcher": "permission_prompt|idle_prompt",
        "hooks": [
          { "type": "command", "command": "/path/to/chime.sh" }
        ]
      }
    ]
  }
}
```

Besides `permission_prompt` and `idle_prompt`, the types she can name include `auth_success`, `auth_storage_failure`, `elicitation_dialog`, `elicitation_url_dialog`, `elicitation_complete`, `elicitation_response`, `agent_needs_input`, `agent_completed`, `quota_auto_resume_fired`, `quota_auto_resume_stale`, `quota_auto_resume_disabled`, and `plugin_notification`. With the matcher omitted, the hook fires on every `Notification` event, which is why her earlier setup was noisy.